**What kind of company is Canto? I saw it in one of Anthropic's customer stories and had never heard of it.**

Canto makes digital asset management software, which thousands of organizations use to organize, find, and share their brand content. The company was founded in 1990, is backed by JMI Equity, and has about 260 employees, according to Anthropic's "Voice of the CEO" customer story about it. That story is an interview with Canto's CEO, Wain Kellum, about rebuilding the company's operating model around agents that run on Claude.